**Duplicating slides and removing leftovers in an unpacked deck**

Copying a slide inside an unpacked `.pptx` involves package bookkeeping, and editing can leave slides, media and rels that nothing refers to any more. Anthropic's `pptx` skill (anthropics/skills on GitHub) has a script for each job. Unreferenced parts are removed by `scripts/clean.py`, which has to wait until `<p:sldIdLst>` is in its final state. Duplication of a slide or of a `slideLayoutN.xml` is done by `scripts/add_slide.py`, which can also work straight on a `.pptx` file when given `-o out.pptx`.

```
scripts/add_slide.py unpacked/ slide2.xml [--after slideN.xml]
scripts/clean.py unpacked/
```